The `ant` CLI can use another credential in place of the Google Cloud settings, or stop with an error, if one is set. Before using it with Claude Models on Google Cloud (Anthropic managed), make sure none of these is set:

- An API key
- An authentication token
- A configuration profile named by `--profile` or `ANTHROPIC_PROFILE`
- Any of Anthropic's federation variables: `ANTHROPIC_FEDERATION_RULE_ID`, `ANTHROPIC_ORGANIZATION_ID`, `ANTHROPIC_SERVICE_ACCOUNT_ID`, `ANTHROPIC_IDENTITY_TOKEN`, `ANTHROPIC_IDENTITY_TOKEN_FILE`